# Exercises with answers: environments, vaults and archiving in Claude Managed Agents

In Claude Managed Agents, a session is one run of a stored agent, an environment sets where its tools execute, and a vault stores credentials.

**Exercise 1.** A team wants the agent's bash commands and file operations to run on its own machines. Which setting applies?

*Answer.* Set the environment's `config.type` to `"self_hosted"`, which moves tool execution to the team's infrastructure. The only other value is `"cloud"`, where Anthropic's infrastructure runs the container.

**Exercise 2.** An agent runs a deployment CLI that needs an API key, and no MCP server is involved. Can a vault help, and what does the sandbox see?

*Answer.* Yes. Vaults hold `environment_variable` credentials for non-MCP services: CLIs, SDKs and direct API calls. Substitution happens at egress, so the sandbox holds a placeholder in place of the key. The exception is a service that sends the secret back, which exposes the real value.

**Exercise 3.** An operator archives an environment while two sessions are using it. What happens to them, and to a session requested a minute later?

*Answer.* The two existing sessions continue. The new one cannot reference the archived environment, and the same rule covers archived agents and memory stores. The operator cannot reverse the step, because archiving is permanent.

**Exercise 4.** A long session is still saving notes when its memory store is archived. Are the later notes stored?

*Answer.* No. The session keeps running, but its writes do not reach the archived memory store.